**Q: When my ninth graders read below level, I figure it's a phonics issue. Won't the `k12-lesson-differentiation` skill start with decoding support for them?**

Not by default. For grades 6–8 and 9–12 with no formative data, the English language arts reference of Anthropic's `k12-lesson-differentiation` skill assumes gaps in vocabulary and background knowledge. It calls academic Tier 2 and Tier 3 vocabulary the most common bottleneck; these are vocabulary categories, separate from the skill's below / at / above tiers. Claude is told to scaffold semantics and syntax first, that is, word meaning and sentence structure, on the grounds that decoding is likely sufficient for word recognition at these grades.